Writing test fixtures for a wholesale coffee supplier's account-review tool, a developer needs one passing and one failing example of the message that hands customer revenue back to Claude's paused script.

That script runs through programmatic tool calling on the Claude API, which lets Claude call tools from code in a code execution container and needs `code_execution_20260120` or later. The passing fixture is a `user` message whose `content` array holds only the `tool_result`:

```json
{
  "role": "user",
  "content": [
    {
      "type": "tool_result",
      "tool_use_id": "toolu_01",
      "content": "[{\"customer_id\": \"C1\", \"revenue\": 45000}]"
    }
  ]
}
```

The failing fixture is the same message with one more block in that array:

```json
{ "type": "text", "text": "What should I do next?" }
```

That single addition makes the reply invalid while a programmatic call is pending. Text after results remains allowed when answering regular client-side tool calls.